A production planner at a bottling plant notices that the weekly numbers look oddly familiar, then finds that no new file has landed in the shared folder for days and that nothing raised an alarm. The access ladder of the custom-connector skill in Anthropic's Claude for Manufacturing plugin names this failure directly: scheduled exports, the Tier 7 way of getting data from a plant system as files on a fixed cadence, stop running silently. Because everything the plugin reports at that tier is as of the last drop, a stalled export leaves it working from old files. According to the ladder, this silent stoppage is exactly why the freshness check in the plugin's `data-consolidate` skill is mandatory rather than nice-to-have.